**We just landed on the Scale tier of the Claude API. Should my forecast assume cheaper tokens now?**

Keep the listed prices in your forecast. All standard usage tiers (Start, Build and Scale) pay the published model rates; what changes between them is rate limits. Claude Opus 5.6, for example, is $4 / MTok for input and $20 / MTok for output on each of them.

Volume discounts are a separate matter. They might be available to high-volume users, and they are negotiated case by case, so nothing is guaranteed until you have an agreement. Enterprise customers can email sales@anthropic.com about custom pricing. Academic and research discounts might be available too.